**`plansDirectory` in Claude Code**

`plansDirectory` sets where Claude Code keeps plan files. With the value `"./plans"` in a team's `.claude/settings.json`, plan files stay inside the repository. That settings file is saved at the top of the repository and committed, so everyone who clones the project gets the same value. The key sits at the top level of the JSON:

```json
{
  "plansDirectory": "./plans"
}
```